A husband and wife keep four accounts with their advisor. When the household is sent to the risk platform ahead of their review, three accounts are accepted and one is turned away. The advisor still wants something useful for the meeting.

For this case, the `/pre-meeting` skill of Claude for Financial Advisors, Anthropic's plugin, gives Claude a specific move. When the analytics platform rejects one account rather than the whole household, Claude offers to leave that account out and analyze the rest. The portfolio total is visibly adjusted, the same choice offered for a position the security search couldn't resolve. Whether to accept is the advisor's call. What Claude never does is reshape the rejected account itself to make it pass.